The finance manager at an online education company worries about one line in her budget. A small research team experiments heavily with Claude, and she wants a monthly ceiling on that team's costs that is separate from whatever the student-facing tutoring product spends.

Workspaces in the Anthropic API Console, launched by Anthropic on September 10, 2024, address this. A Workspace is a distinct environment within an organization, and monthly spend limits can be set on a per-workspace basis. Anthropic describes this as giving fine-grained control over API usage costs. If the research team's work sits in one Workspace and the tutoring product in another, she and the developers can set a monthly spend limit for the research Workspace and choose a different one for the tutoring Workspace.